Say the stored `tls.crt` of a Claude Enterprise MCP tunnel fails its check against the new certificate authority (CA) that you supplied with its key. No CA gets revoked at this point. Fix whatever error setup reported, if any, and issue the certificate once more. Leave the old Secret name in your records untouched, since by now the Helm value `certificates.caSecret` has been set to the new name. The step being rerun is **Issue a server certificate from the new CA**.